Since last week, Claude Code has behaved oddly in Xiomara's thesis repository, and she can't tell whether to blame the tool or something she added. She was about to delete her setup and rebuild it from nothing.

The first test against a clean configuration is much smaller: run `claude --safe-mode`, which launches a session with customizations such as `CLAUDE.md`, skills, plugins, hooks, and MCP servers disabled, then repeat the action that misbehaved.

If the trouble disappears, one of the disabled items is responsible, and the check for each item narrows it down. `/context` shows what loaded into the context window, including memory files and skills. `/mcp` shows MCP servers with their connection status, and `/hooks` shows active hook configurations. If the trouble survives safe mode, the next step is a session with none of her own configuration.